Seven steps take a pull request from untouched to reviewed when the Code Review Plugin from Anthropic handles it. Three are preparation: deciding if a review is needed at all, collecting the repository's relevant CLAUDE.md guideline files, and summarizing what the pull request changes. The fourth starts 4 agents reviewing in parallel. The last three assign every issue a confidence score between 0 and 100, discard anything under 80, and output the result. A single command, `/code-review`, runs the whole sequence.